A context and an empty config struct are the two arguments a Go developer passes to create a client for Claude Platform on AWS. The setup begins with `go get github.com/anthropics/anthropic-sdk-go/v2`. The code then imports the `aws` path of that module and calls its constructor:

```go
import anthropicaws "github.com/anthropics/anthropic-sdk-go/v2/aws"

anthropicaws.NewClient(ctx, anthropicaws.ClientConfig{})
```

With the config left empty, `AWS_REGION` and `ANTHROPIC_AWS_WORKSPACE_ID` must be set in the environment, because neither value falls back to a default. The constructor's name is `anthropicaws.NewClient`.